**Is the Claude Files API still a beta feature in Java?**

*My notes say file uploads on the Claude API need a beta flag. I'm starting a new Java service and want to know whether that's still true before I write anything.*

Your notes are out of date. The Files API, which lets you upload a file once and refer to it by ID in messages, has left beta. With the Anthropic Java SDK you reach it through `client.files()`, and you attach no beta header to the request. The one condition is the SDK version: this access path needs version 2.56.0 or later of the Java SDK, so check the dependency in your build file and upgrade if it is older.